Orla Finance Ai Recipes is a plugin listed on the Claude marketplace. It packages finance recipes as skills, among them orla-recipe-bills-due and orla-recipe-approval-matrix. Each skill has two ways of working. It can run on a file that the user attaches, or, when the Orla plugin is connected, it can run on live books. The listing sums up the idea in the phrase "Finance recipes as skills."